**Q: Can a Claude Approvals rule react to how serious the problems are that my custom classifier found?**

Yes. Add `.severity` to the classifier's name in a condition, and it reads the classifier's worst open finding:

```
"repo/api_review.severity >= high"
```

The value is one of `none`, `minimal`, `low`, `medium`, `high`, or `critical`. This form needs `findings` in the `tools` list of the classifier's `def.yml`. That entry lets a run report findings as new review threads on the pull request and resolve or reopen its own. Severity isn't an output that you declare, so don't name an output `severity`. Claude Approvals is in public beta on Team and Enterprise plans.